**Recognizing a key-press tool call in the Claude Messages API**

A request to press a key appears in the Claude Messages API as a `"tool_use"` block whose `toolset_name` reads `"computer"` and whose `name` reads `"key"`. What to press is held in `input`, typed as `ComputerKeyInput`. The invoking party is held in `caller`, typed as `ToolUseCaller`, and the block's `id` follows the pattern `^[a-zA-Z0-9_-]+$`. A block with these six fields is a `ComputerKeyToolUseBlock`.